**Q: Before my team adds the OpenText SDP plugin to Claude, I'd love to see exactly what an assistant can call. How many tools does it come with, and what are they named?**

OpenText SDP, the official Model Context Protocol (MCP) server for OpenText delivery products, lists nine tools on its Claude marketplace page:

- `add_comment`
- `create_entity`
- `get_entities`
- `get_entity`
- `get_entity_field_metadata`
- `get_entity_labels`
- `get_entity_type_metadata`
- `get_entity_types`
- `update_entity`

Six of the nine names begin with `get_`, and the remaining three are `add_comment`, `create_entity`, and `update_entity`. Note that `get_entity` and `get_entities` are separate tools, as are `get_entity_types` and `get_entity_type_metadata`. The plugin's stated purpose is to let AI assistants securely search, create, and update work items and delivery data in OpenText delivery products.